The post "Introducing Claude Sonnet 4.5 in Amazon Bedrock" appears on the AWS blog, where AWS used it to announce Anthropic's Claude Sonnet 4.5 model on Amazon Bedrock. Its address is https://aws.amazon.com/blogs/aws/introducing-claude-sonnet-4-5-in-amazon-bedrock-anthropics-most-intelligent-model-best-for-coding-and-complex-agents/. Anthropic lists the post among the additional resources for Claude on Amazon Bedrock's `bedrock-runtime` endpoint, next to pricing references from AWS and from Anthropic.